### Passing more than one ID to a usage filter

*My product spans two Claude workspaces and two API keys. I was about to join the IDs with commas in one parameter. Is that the right format?*

Repeat the parameter instead, once for each ID. The usage endpoint of the legacy Usage and Cost API takes several `api_key_ids[]` and several `workspace_ids[]` entries together in the same request:

```bash
curl "https://api.anthropic.com/v1/organizations/usage_report/messages?\
starting_at=2025-01-01T00:00:00Z&\
ending_at=2025-01-08T00:00:00Z&\
api_key_ids[]=apikey_01Rj2N8SVvo6BePZj99NhmiT&\
api_key_ids[]=apikey_01ABC123DEF456GHI789JKL&\
workspace_ids[]=wrkspc_01JwQvzr7rXLA5AGx3HKfFUJ&\
workspace_ids[]=wrkspc_01XYZ789ABC123DEF456MNO&\
bucket_width=1d" \
  -H "anthropic-version: 2026-10-21" \
  -H "x-api-key: $ANTHROPIC_ADMIN_KEY"
```

Swap in your own `apikey_...` and `wrkspc_...` values. The call authenticates with Admin API credentials for your Claude Console organization; a key scoped to a single workspace doesn't work for this endpoint.